A biotech analyst has a long table of genes from comparing two cell clusters. His manager asks how many of them count as real differences, and he needs a clear cutoff.

The table came from totalVI, a model for CITE-seq data (RNA plus surface proteins). Anthropic's Bio-Research plugin includes an scvi-tools skill whose totalVI reference applies two conditions at once. A gene counts as significantly differentially expressed only when its `is_de_fdr_0.05` column is true and the absolute value of its `lfc_mean` column is greater than 1:

```python
de_rna = model.differential_expression(groupby="leiden", group1="0", group2="1")
de_sig = de_rna[
    (de_rna['is_de_fdr_0.05']) &
    (abs(de_rna['lfc_mean']) > 1)
]
print(f"Significant DE genes: {len(de_sig)}")
```

The `&` means a gene that meets only one condition is dropped. Taking the absolute value keeps large shifts in either direction.